Claude Opus 4.1, Claude Opus 4 and Claude Sonnet 4 share one set of counts for the tool use system prompt, which the Claude API adds automatically when tools are provided. It is 313 tokens for `tool_choice` of `auto` or `none` and 315 tokens for `any` or `tool`. All three models are retired except on Claude Models on Google Cloud (Google managed), with Bedrock as a further exception for Claude Opus 4.1.